One MCP sampling reply can request more than one tool call. Asked about the weather in Paris and London, for instance, the sampled model can request `get_weather` twice, and the client returns both requests together in an array:

```json
{"role": "assistant", "content": [{"type": "tool_use", "id": "call_abc123", "name": "get_weather", "input": {"city": "Paris"}}, {"type": "tool_use", "id": "call_def456", "name": "get_weather", "input": {"city": "London"}}], "model": "claude-3-sonnet-20240307", "stopReason": "toolUse"}
```

The value `"toolUse"` signals that the model wants to use tools. This is the tool-use form of `CreateMessageResult`, the `sampling/createMessage` result in Model Context Protocol schema 2026-07-28, where it carries a deprecation notice (SEP-2577).